**Can the Claude advisor model use my tools or follow my system prompt?**

*I've defined search and file tools. Can the advisor call them to check things, and does its reasoning get passed to my main model?*

No on both points. In the Claude API advisor tool (beta), the advisor model, which your main executor model consults for guidance, runs without tools and without context management. It operates under its own system prompt, supplied by Anthropic. Your system prompt and tool definitions do reach it, but as part of the quoted transcript that it reads. In the other direction, the executor receives the advice text only. The advisor's thinking isn't passed along, so the executor continues from the written advice.